**Timeline: one research session from creation to the last turn (Claude Managed Agents)**

This walkthrough follows a single Claude Managed Agents session and notes which adjustment is available at each moment. The session references a stored, versioned agent that other sessions share.

**At creation.** The developer wants a different model and no system prompt for this run. `model`, `system` and `skills` can depart from the agent's values only now, through `agent_with_overrides`. In Python:

```python
session = client.beta.sessions.create(
    agent={
        "type": "agent_with_overrides",
        "id": agent.id,
        "model": "claude-opus-5-6",
        "system": None,
    },
    environment_id=environment_id,
)
```

**On reading the response.** Its `agent` object displays the configuration after the overrides, yet `id` and `version` still name the base agent, so the session can be traced to its origin. The agent resource is unmodified and has no new version.

**Between two turns.** The developer decides the agent should cite sources in a particular format. The configured `system` field cannot be edited at this stage, so a `system.message` event goes out to append system-level context.

**Later, with the session `idle`.** Web search and web fetch should now stick to a handful of sites. Unlike the model, `tools` and `mcp_servers` remain changeable through `sessions.update()`. The developer sends a complete replacement `agent.tools` array that carries new `allowed_domains` / `blocked_domains` settings, keeping the toolset's `default_config` and `configs` and each custom tool's `permission_policy`, since omitting them returns the policy to `always_allow` and turns disabled web tools back on.

**For the remaining turns.** The new domain lists apply until the session ends. They are never written back to the agent object.